**The roster of a human-agent team**

The roster, in Claude Academy's course "Building effective human-agent teams," is a written list that includes agents as well as people. It names every recurring job the team has and assigns each job exactly one owner. A team can ask its agent to propose the list based on what the agent is able to read, but the people on the team are the ones who decide.